**Runbook: conversations fail after a credential change**

*Alert.* Right after a deploy that changed credentials, continue requests on message threads return 404. Message threads are a Claude Messages API beta (header `message-threads-2026-08-12`): a create request stores the conversation, and each continue request adds new messages to it.

**Step 1: confirm the error.** Look for `thread_not_found` in `error.details.error_code`. If the deploy also introduced a model name that doesn't exist, that returns a 404 too. The `thread_not_found` response never names its cause, so compare the failing request with the create request yourself.

**Step 2: compare the sender.** A continue request from another organization, workspace, user or service account than the creator's gets this error. A thread started with a workspace key (legacy) stays with that key. On Claude Platform on AWS, every request must be signed with credentials for the IAM role or IAM user that created the thread.

**Step 3: compare the `passthrough` user profile ID.** Adding, changing or omitting it relative to the create request also triggers `thread_not_found`. Send one ID on all requests of a thread, or on none. When the difference is a bug, correct the ID and retry the continue request, because replaying can lose earlier thinking blocks.

**Step 4: replay if the thread still can't be continued.**

1. Remove `cache_control` breakpoints from earlier messages in your copy. If you place message breakpoints yourself, keep one on the last block, which holds the request within the limit of 4.
2. Send the full conversation with `system` and `tools` in a new create request, minus any response that stopped with `schema_enforcement_failed`.
3. Use the new response `id` for the next turn, with the same workspace and the same API key, user or service account from then on.